A release manager, Dmitri, asks for a review of a large branch that runs in the cloud. The last time he tried, his tool stopped waiting after half an hour while the review was still going. He wants to know how long it will hold on now.

Claude Code 2.1.260 raised that wait for long-running cloud reviews to up to 45 minutes. The previous limit was 30 minutes. The longer wait applies to both ways of starting the review, the slash command and the command-line form:

```
/ultrareview
```

```bash
claude ultrareview
```

A review that needs 40 minutes would have outlasted the old 30-minute wait, but it falls within the 45 minutes allowed in 2.1.260.